# Worked Example: Adding a Memory Store to the Linear Bridge

Suppose the Linear × Claude Managed Agents bridge, from `managed-agents/linear` in the anthropics/claude-quickstarts repository, is already answering issues, and you want persistence across sessions. The quickstart's extension for that is a memory store, and adding one follows the project's general pattern for new resources: each resource is one more file.

**Add the file.** Create `memory_stores/<name>.yaml`. The same pattern covers `vaults/<name>.yaml` and an additional `agents/<name>.md`.

**Apply it.** The `ant` CLI's `ant apply` command creates the resource and records it in `claude-lock.json`. The full form of the command is `ant apply --yes agents environments memory_stores vaults`, listing whichever directories exist. With no `vaults` directory in this example, the command becomes:

```bash
ant apply --yes agents environments memory_stores
```

List the directories by name and do not pass `.`. To see the plan beforehand, use `--dry-run`. The `--yes` flag is there for cases with no terminal to answer the confirmation prompt. Credentials must come from `ant auth login` or an exported `ANTHROPIC_API_KEY`, since `ant apply` ignores `.env`.

**Read the ID.** In `src/resources.ts`, load the store's ID the same way the agent's ID is loaded.

**Attach the store.** On `sessions.create`, pass the memory store as a resource, using the ID recorded in `claude-lock.json`:

```
resources: [{type: "memory_store", ...}]
```